**Q: Is `speed` always a top-level request field for Claude, or does it move around between products?**

It moves. The setting itself is the same, `speed: "fast"`, and it opts you in to fast mode, which gives up to 2.5x higher output tokens per second at premium pricing on supported models. Where you write it depends on the Claude Platform product:

- **Messages API:** put it on the request.
- **Managed Agents:** put it on the agent's model object.

A top-level field is therefore right for Messages API calls, while an agent carries the setting as part of its model object. In both cases the model must have fast mode on your platform. For Messages API requests, some models also need the `fast-mode-2026-02-01` beta header. Microsoft Foundry differs again: you leave out `speed` and call a deployment of a `-fast` model ID.